The argument `N` in `anthropic.ThinkingConfigParamOfEnabled(N)` is a token budget for thinking, Claude's internal reasoning. This Anthropic Go SDK helper is how thinking is enabled on older Claude models, those before 4.6. The Claude API sets two limits: `N` has a minimum of 1024 and must be less than `MaxTokens`.

```go
// fields of anthropic.MessageNewParams for a pre-4.6 model
MaxTokens: 16000,
Thinking:  anthropic.ThinkingConfigParamOfEnabled(4096),
```

Newer models differ. The helper is deprecated on Opus 4.6 and Sonnet 4.6, and it returns a 400 on Fable / Mythos 5/5.1/5.2, Opus 4.7+ and Sonnet 5+.